**Holding downloaded files until a person decides**

A file fetched by a browser agent should stay unexecuted and out of the conversation until a human chooses otherwise. Three setup measures accompany that rule for the SDK browser toolset (beta, Python and TypeScript). The folder is made by you with permissions `0700`. Its mount options are `noexec,nosuid,nodev`. It sits beyond the reach of any shell tool, file tool or other tool available to Claude. That folder is the download directory, which the file policy identifies as `download_dir` in Python and `downloadDir` in TypeScript.